**Q: Which tools does the reminder project in "Claude with Google Cloud's Vertex AI" use?**

That Claude Academy project uses three custom tools, which work together:

- **Get the current date time** tells Claude today's date and the exact time.
- **Add duration to date time** does the math of adding a time period to a date.
- **Set a reminder** creates the future notification.

Each one covers a gap in what Claude can do alone: knowing the exact time, adding time reliably over many days, and creating a reminder. You implement them one at a time, starting with the date and time tool to learn how tool calling works, then building up to the more complex functionality.